**How do I lock a Claude Code deploy job to staging only?**

Restrict both tools and tokens. With one MCP server per environment, pre-approve only the staging server's three tools and give the job the staging token alone:

```yaml
- name: Release to staging and roll back if it is unhealthy
  env:
    ANTHROPIC_API_KEY: ${{ secrets.ANTHROPIC_API_KEY }}
    DEPLOY_STAGING_TOKEN: ${{ secrets.DEPLOY_STAGING_TOKEN }}
  run: >
    claude -p "Release version ${{ github.sha }} of the claims portal to staging,
    then call status. If the 5xx rate on any endpoint is over 1%, roll back."
    --allowedTools "mcp__deploy-staging__release,mcp__deploy-staging__status,mcp__deploy-staging__rollback"
    --permission-mode dontAsk >> release-notes.md
```

The dev and production servers receive no valid token, so they refuse the job. In `dontAsk` mode, a deployment tool off the list is denied. One exception applies: if the runner's managed settings include `allowManagedPermissionRulesOnly`, Claude Code ignores `--allowedTools`, and the tools must be allowed in those managed settings.